A chat product often mixes one-line questions with hard ones, and the one-line questions shouldn't take the time and tokens of deep reasoning. Claude Fable 5.2 thinks before almost every reply at `high` and above. Asking it in the prompt to think less didn't stop its thinking at `medium` and above in Anthropic's testing. What reduces latency and spend on the simple turns is a lower setting of the effort parameter, whose levels are `low`, `medium`, `high`, `xhigh`, and `max`.